**Why are the pauses between Claude SDK retries so uneven? Sometimes it's under a second, sometimes much longer.**

Two different rules set the delay. If the failed Claude API response has a `retry-after` header, the SDK waits for exactly the period that header gives. With no such header, it switches to exponential backoff, meaning the pause grows across attempts, within a range of 0.5 to 8 seconds. So the sub-second gaps are early backoff steps, and a wait beyond 8 seconds comes from `retry-after`.

Should you ever replace the SDK with your own HTTP calls, you take over this logic: honor `x-should-retry` (whether to retry) and `retry-after` (how long to wait), apply backoff, and put a limit on the number of retries.